A cautious backend engineer dislikes running shell scripts without knowing what they install and change. His team uses Anthropic's web-artifacts-builder skill to build claude.ai artifacts, and he wants a rundown of the step that packs the React app into one file. That step is:

```bash
bash scripts/bundle-artifact.sh
```

According to the skill, the script does four things. It installs the bundling dependencies parcel, @parcel/config-default, parcel-resolver-tspaths and html-inline. It creates a `.parcelrc` config with path alias support. It builds the app with Parcel, without source maps. Finally, it uses html-inline to inline all assets into a single HTML file, `bundle.html`. For his review, this means four packages added, one config file written, and a finished artifact that ships with no source maps.